At a travel-booking company, seven services in seven languages each call Claude, and the platform engineer must move them all to Amazon Bedrock with a bearer token. Every standard Anthropic SDK client can be pointed at `bedrock-mantle`, Bedrock's Messages API endpoint, by setting the base URL to `https://bedrock-mantle.{region}.api.aws/anthropic` and supplying the token as the API key. Only the spelling of the options changes:

| Language | Standard client | Base URL | Bearer token |
| --- | --- | --- | --- |
| TypeScript | `Anthropic` | `baseURL` | `apiKey` |
| Go | `anthropic.NewClient()` | `option.WithBaseURL()` | `option.WithAPIKey()` |
| Java | `AnthropicOkHttpClient.builder()` | `.baseUrl()` | `.apiKey()` |
| C# | `AnthropicClient` | `BaseUrl` | `ApiKey` |
| PHP | `Anthropic\Client` | `baseUrl` | `apiKey` |
| Ruby | `Anthropic::Client` | `base_url` | `api_key` |
| Rust | `Client::builder()` | `.base_url()` | `.api_key()` |

Authentication on this path is limited to bearer tokens. A service that must sign requests with AWS SigV4 needs its SDK's dedicated Mantle client.